**Q: I'm planning a trip and would rather not book the flight and the hotel separately. I heard the lastminute.com plugin for Claude only deals with flights. Is that true?**

No, its listing describes more than flights. The lastminute.com entry in the Claude marketplace, at claude.com/marketplace/plugins/lastminute-com, says users can search, compare and book three kinds of travel directly through Claude: flights, hotels and dynamic packages. A dynamic package is a flight and a hotel together, which the listing writes as "flight + hotel", so it matches the combined booking you have in mind. The listing says these options span a global network of airlines and hotel suppliers, and it names booking alongside searching and comparing.